**Go SDK, Managed Agents: syntax for the `auto` permission policy? Any minimum version?**

You need version 1.72.0 or later of Anthropic's Go SDK. The policy sits in the `DefaultConfig` of the agent toolset (`anthropic.BetaManagedAgentsAgentToolset20260401Params`), which you supply when creating the agent through `client.Beta.Agents.New`. `PermissionPolicy` is a union, and you choose `auto` by setting `OfAuto` to a pointer to an empty struct:

```go
DefaultConfig: anthropic.BetaManagedAgentsAgentToolsetDefaultConfigParams{
    PermissionPolicy: anthropic.BetaManagedAgentsAgentToolsetDefaultConfigParamsPermissionPolicyUnion{
        OfAuto: &anthropic.BetaManagedAgentsAutoPolicyParam{},
    },
},
```

Under `auto`, a tool call can pause until your application approves or denies it, so the code that reads the session's event stream has to answer those pauses. If your project is on an SDK release older than 1.72.0, upgrade first.